Kindora is an AI-powered platform for intelligently matching charities with funders. A nonprofit executive built it using Claude Sonnet, according to Anthropic's Founder's Playbook. The tool filters thousands of matches down to the few worth pursuing. Kindora also has an MCP connector, which lets nonprofits access its prospecting tools directly within Claude.